A new team lead reads the shared notes that @Claude keeps for his Slack workspace and finds a list of tools. He assumes Claude can open everything on it, and wonders whether that's right.

It isn't a safe assumption. The `claude-tag-oncall` plugin, from Anthropic's `anthropics/claude-tag-plugins` repository, keeps an oncall memory, saved in the workspace's shared notes that Claude rereads at the start of every conversation. The plugin has Claude record which connectors exist in the workspace in that memory's tools list. It also has Claude treat the list as a record of what exists, not as access it has.

Actual access comes from agent connectors, the admin-configured credentials Claude holds itself. When none of them reaches the data an investigation needs, Claude asks the people in the thread for a paste, an export or a link.